**Version 0.12.0 of the Anthropic TypeScript SDK**

Version 0.12.0 of the Anthropic TypeScript SDK (anthropic-sdk-typescript) was released on 2023-12-21 with one listed change, and that change was breaking. It removed two headers, `anthropic-beta` and `x-api-key`, from the param types, the TypeScript types that describe the parameters of a request. The release came two days after version 0.11.0, which had added the messages endpoint.